An organization on Claude Enterprise can run out of room for MCP tunnels in two ways that claude.ai reports by name. Once its unarchived tunnels, research preview tunnels in claude.ai included, total 10, the message is "Limit of 10 tunnels reached". Once a single tunnel holds 2 certificate authority (CA) certificates that haven't been revoked, either setup fails at the limit or claude.ai displays "Limit of 2 certificates reached".